# Design Note: Offline Plugin Loading and the Background Marketplace Check in Claude Code

Claude Code separates plugin startup into two phases that run in order. The first reads only local files, and the second deals with marketplaces, the catalogs that plugins are installed from.

## Phase one: load from disk

At session start, plugins come from two local sources under `~/.claude/plugins/`, and the network is not used:

* `installed_plugins.json` holds one record per install, giving its `scope`, `installPath`, and `version`.
* `cache/` holds the plugin files.

## Phase two: compare settings with disk

After the session has started, Claude Code examines the marketplaces that settings declare. The work happens in the background, and two situations lead to a fetch.

**The marketplace is declared but unrecorded.** `known_marketplaces.json` is the record of marketplaces that Claude Code has already fetched. If a declared marketplace is absent from it, Claude Code clones that marketplace. It can also download enabled plugins that have not been cached yet. When the session is interactive, Claude Code goes on to reload plugins.

**The marketplace is declared with a different source.** If its source changed in settings, Claude Code fetches the marketplace again from the new location.

## Consequences for users

The order of the phases explains a timing effect. A plugin that settings enable but that isn't cached cannot be part of the initial load, since that load reads only what is already on disk. It can arrive later, once the background check has cloned its marketplace. In the same way, a session that starts just after a marketplace source was edited first loads plugins from the existing cache, and the re-fetch from the new source comes afterward.